**Blocked connectors list in Claude for Government**

**Blocked connectors** is a list on the Claude for Government **Config** page, found under the **Any connector** choice of the **Member-added connectors** setting. It names connectors to block in Claude Code and is empty by default. Entries made by server URL also apply to plugins' servers in Claude Desktop 2.16120.0 or later. An entry made by **Server name** matches the name that a connector is given, not the server that it reaches.